**`kubectl apply -f rendered.yaml` for a Claude Enterprise MCP tunnel**

`kubectl apply -f rendered.yaml` deploys the rendered Helm chart of a Claude Enterprise MCP tunnel, and Kustomize can be used in its place. Before it, edit `values.yaml` and generate the file from the directory that holds `values.yaml`, using the chart version and digest that you verified:

```bash
helm template mcp-tunnel \
  oci://us-docker.pkg.dev/anthropic-public-registry/charts/tunnel:<chart-version>@<chart-digest> \
  -n mcp-tunnel \
  -f values.yaml > rendered.yaml
```

After the deploy, watch with `kubectl -n mcp-tunnel rollout status deployment/mcp-tunnel` and `kubectl -n mcp-tunnel get pods -l app.kubernetes.io/component=gateway`.